Detecting a user's mood and redirecting to an agent when appropriate is one of the features built into a support chat project that Anthropic publishes on GitHub. The same app shows thinking and debug information in real time and visualizes the knowledge base sources. Claude powers the chat itself, Amazon Bedrock supplies contextual knowledge retrieval, and the highly customizable interface is made from shadcn/ui components. The project is the Claude Customer Support Agent quickstart in anthropics/claude-quickstarts.